Live translation in the Claude mobile apps opens each session with a short notice. Both people sharing the phone see, each in their own language, that Claude is an AI translating the conversation. They then take turns speaking, and neither has to tap anything between turns. Claude shows each translation on the screen and says it aloud. Live translation is in beta for Pro, Max, and Ultra plans and works in Claude for iOS (iPhone only) and Claude for Android.